**Q: I've shipped plenty of iOS apps, and my instinct with Zoom's Meeting SDK is to get plain joining working before I let users start meetings as host. Does the Zoom plugin's guide agree?**

It does. The Meeting SDK iOS Guide in the partner-built Zoom plugin for Claude, found in anthropics/knowledge-work-plugins, recommends a staged build. Step one reads "Achieve stable default UI join path first," which means getting an app to join a meeting reliably with the default UI. Step two reads "Add host-start and advanced features after baseline is stable." Host-start, starting a meeting as its host, waits along with the advanced features until joining through the default UI is stable.